**Host secrets and Claude Code dev containers**

The `~/.ssh` directory and cloud credential files are examples of host secrets, meaning sensitive files that live on your own machine. When Claude Code runs in a dev container (an isolated Docker environment defined for a project), avoid mounting these files into it. Prefer tokens that are scoped to a single repository or that expire after a short time. Under `--dangerously-skip-permissions`, a malicious project can exfiltrate anything accessible inside the container, and a mounted secret would be accessible there.